**Q: I attached a memory store with `access: "read_only"` to a Managed Agents session. Does a self-hosted `EnvironmentWorker` respect that on the local copy?**

For the file tools, yes, with no configuration from you. `EnvironmentWorker` adds every memory store directory of the session (the local copies at `/mnt/memory/<store>/`) to the `AgentToolContext` option `allowed_roots`, so `read`, `write`, `edit`, `glob` and `grep` can reach them. For stores attached with `access: "read_only"`, it also adds the directory to `read_only_roots`, under which `write` and `edit` refuse paths. TypeScript spells the options `allowedRoots` and `readOnlyRoots`; Go uses `AllowedRoots` and `ReadOnlyRoots`.

The confinement stops at the file tools. It is a guardrail rather than a sandbox, and `bash` is not constrained by it. Managed Agents is in beta.